**Design question: our desktop agent sometimes reaches a checkout page, and a person must sign off on purchases. At what point in the code does that gate belong?**

Put it inside the loop over `tool_use` blocks, so that the check happens before each block runs. With Claude's computer use toolset (`computer_toolset_20260801`), one Messages API response can hold a batch action, which is several `tool_use` blocks that your application runs in order. A batch can complete a multistep action within one turn.

For a checkout, a single response could contain a click on a field, some typing and a click on the confirm button. A gate that fires only after the turn's blocks have run would ask for approval of a purchase already made. Checking ahead of each block lets the person decide before the consequential action executes.